**What the NVIDIA Skills plugin covers first**

The NVIDIA Skills plugin, made by NVIDIA and listed in the Claude marketplace, begins its coverage with cuOpt vehicle-routing optimization. Its listing names three problem types under that heading by their abbreviations: VRP, TSP and PDP. The work is done via the cuOpt Python API. NVIDIA's description presents routing as the starting area within a wider scope of agent skills for accelerated-computing workflows.